An aquarium's staff-tools developer ends her download loop with a home-made rule: keep asking for more cloud conversations until a batch looks short. She also expects the earliest conversations to arrive first, and they do not.

The Compliance API remote session list, `GET /v1/compliance/apps/sessions/remote`, gives an explicit signal for the end. Each response has a `next_page` token. When it is not `null`, more results remain, and she sends its value as the `page` query parameter on the next request. When it is `null`, the loop stops.

A response holds at most `limit` sessions, 100 by default and 500 at most. The default sort, `order_by=created_at`, is reverse chronological, so the newest sessions come first and the oldest arrive on the last page. The endpoint is limited to Claude Enterprise organizations and requires the `read:compliance_user_data` scope on a Compliance Access Key.